While exporting a long list of role permissions, a data engineer named Oskar noticed that the string for fetching more results looked encoded. He started decoding it so that he could compute later positions himself.

He should drop that shortcut. In the Claude API, List Compliance Role Permissions pages through results with the optional `page` query parameter, a string. Its value is the token from the previous response's `next_page` field, passed back unchanged:

```bash
curl "https://api.anthropic.com/v1/compliance/organizations/$ORG_UUID/roles/$ROLE_ID/permissions?page=$NEXT_PAGE" \
    -H 'anthropic-version: 2026-10-21' \
    -H "Authorization: Bearer $ANTHROPIC_COMPLIANCE_API_KEY"
```

The token is opaque, meaning that clients should not parse it or interpret its contents. Its format may change without notice, so Oskar's decoding logic could break, and he should simply store and return the string.